**Q: I'm new to the Anthropic Terraform provider. Once I list deployments, what information do I actually get back about each one?**

The `anthropic_beta_deployments` data source returns Claude Managed Agents deployments in a list called `items`, and each entry has 17 read-only attributes. They fall into these informal groups:

- Identity and description: `id`, `name`, `description`, `metadata`
- What runs and where: `agent`, `environment_id`, `schedule`
- Settings for sessions created from the deployment: `async_tools`, `budget`, `initial_events`, `resources`, `vault_ids`
- State: `status`, `paused_reason`
- Timestamps: `created_at`, `updated_at`, `archived_at`

Several of these, such as `agent`, `budget` and `schedule`, are nested attributes with fields of their own.